**Q: Ran `install-agent-sandbox.sh` and it printed some stuff about an existing controller and installed nothing. We already have the right version by tag, so what gives?**

That is the intended behaviour. The script installs the Agent Sandbox controller for Claude Managed Agents sandboxes on Kubernetes clusters other than GKE. When the cluster already has a controller or its CustomResourceDefinitions, the script changes nothing and prints what it found.

The one exception is a controller whose image names the recorded digest. An image named by tag alone does not count, which explains your result. The `--replace` flag can swap a controller installed with the script or with `kubectl apply`, but it installs without looking, so check the cluster and dry-run the manifest first. Change a controller that Helm or another tool manages with that tool alone.